Setting a daily budget on Amazon Ads, or pausing and enabling a Sponsored Products campaign there, is possible from Claude with Windsor.ai for Paid Media. For TikTok Ads and Microsoft Ads (Bing), the plugin's listed changes are setting budgets and pausing or enabling campaigns and ad groups, with individual ads included on TikTok Ads. The marketplace listing says Claude seeks the user's confirmation for every one.